**Q: I was browsing the Claude marketplace and noticed a "Verified" badge on the AppTweak API plugin. I take that to mean Anthropic checked who the developer is. Have I got that right, and which categories is the plugin filed under?**

You have it right. In the Claude marketplace, Verified is a developer tier, and Verified plugins come from developers whose identity Anthropic has verified. The AppTweak API plugin holds that tier, and its maker is AppTweak. The badge, as the marketplace defines it, is a statement about the developer's identity. As for categories, the AppTweak API plugin is filed under two of them: Engineering and APIs.